Pasting the stop's name into the prompt and asking Claude to repeat it was how a walking-tour app planned to track its narration scripts. The app sends many scripts together through the Message Batches API, which already has a place for the caller's own label.

In the Anthropic Rust SDK, `BatchCreateRequest` wraps one request in a batch. Its builder takes two things: `.custom_id(id)` for the caller's identifier and `.params(params)` for a `BatchCreateRequestParams` value (a `MessageCreateParams` is not what it takes).

```rust
let requests = [("old-bridge", "Narrate the old bridge"), ("fish-market", "Narrate the fish market")].map(|(id, prompt)| {
    let params = BatchCreateRequestParams::builder()
        .model("claude-opus-5-6")
        .messages([MessageParam::user(prompt)])
        .max_tokens(16000)
        .build();
    BatchCreateRequest::builder().custom_id(id).params(params).build()
});
```

Results arrive in any order, and each one carries the label as `line.custom_id`, so the prompts need no echo instruction.